**Blackbaud connector setup for individual users**

The Blackbaud connector gives Claude access to Raiser's Edge NXT fundraising data, and an individual user connects it as follows:

1. Log in to Claude with an enterprise account.
2. Open the connectors directory.
3. Search for Blackbaud, open its page, and connect it to Claude.
4. Sign in with a Blackbaud ID and grant permissions.

When setup is complete, the connector shows as "Connected".